**Q: For each unknown address, what data does the TRES plugin's third-party contacts export actually pull back?**

The `tres-export-3rd-party-contacts` skill in the TRES Finance plugin queries TRES's `accountTxsSummary` and selects this shape:

```graphql
totalCount
results {
  accountIdentifier
  displayName
  inflowTxCount
  outflowTxCount
  inflowFiatValue
  outflowFiatValue
}
```

`totalCount` sits at the top level and tells Claude how many entries to collect while paginating. Each result carries six fields: `accountIdentifier` for the address, `displayName`, the transaction counts `inflowTxCount` and `outflowTxCount`, and the fiat values `inflowFiatValue` and `outflowFiatValue`. The counts and values feed the workbook's "Address details" tab.